**Our backend is Go and PHP, not Python. What exactly would Claude Managed Agents replace in our code?**

Look for the loop around your Messages API call. Claude Managed Agents (beta) is managed infrastructure that stands in for a hand-written agent loop, so most of the code that calls the model, runs tools and appends results to the history goes away. The call to search for depends on the language:

| Language | Call |
| --- | --- |
| Go | `client.Messages.New()` |
| PHP | `$client->messages->create()` |
| Python | `client.messages.create()` |
| C# | `client.Messages.Create()` |
| Java, Rust | `client.messages().create()` |
| CLI | `ant messages create` |
| HTTP | `POST /v1/messages` |

It replaces most of the loop rather than all of it: custom tools still run in your client.